**Does the secret manager use a different kind of authentication?**

For the three cloud secret managers, a self-hosted Claude Managed Agents server authenticates in a way that it also uses elsewhere. When it stores vault credential secrets on AWS or Google Cloud, the method matches the one for inference. When it stores them in Azure Key Vault, the method matches the one for Microsoft Foundry, which is Microsoft Entra ID. This applies to a `secret_store` section of type `aws_secrets_manager`, `gcp_secret_manager` or `azure_key_vault`.